On Monday morning, a help desk technician at an architecture firm gets several tickets with the same complaint: the Claude program on people's computers won't come up, and neither will the website. The technician checks the web filter, sees that `claude.ai` is explicitly permitted, and is ready to rule out the network.

The filter is still a likely cause. Permitting `claude.ai` alone is not sufficient, because Claude Desktop and claude.ai in a browser pull their application code and user content from separate Anthropic CDN (content delivery network) hosts. When a network lets `claude.ai` through but blocks those hosts, both apps can fail to load. The technician should look in the filter's logs for denied requests to `assets-proxy.anthropic.com` and to `*.claudeusercontent.com`, the origins that serve artifacts, and then have those hosts allowed.